Claude Chat is Anthropic's chat interface, available at Claude.ai, and it runs in the browser, on desktop and on mobile. It serves quick queries, conversational drafting and day-to-day questions, and Anthropic's Claude Science product guide lists its primary users in a life sciences organization as all staff. The guide offers two examples: a medical writer might pressure-test a mechanism-of-action narrative, and a discovery scientist might summarize a stack of papers ahead of a program review.